**I'm building a router across Claude Fable 5, Fable 5.2, Opus 5.6, Sonnet 5.6 and Haiku 5.5. Does it need separate size checks per model?**

For those five models the two size limits match. Claude Fable 5, Claude Fable 5.2, Claude Opus 5.6, Claude Sonnet 5.6 and Claude Haiku 5.5 each have a 1M-token context window and a max output of 128K tokens.

The 128K figure is the limit for the synchronous Messages API. If your router also sends work to the Message Batches API, note that Claude Haiku 5.5 supports up to 300k output tokens there with the `output-300k-2026-03-24` beta header. The five models do differ in price, default effort and knowledge cutoff.